**Why a lone Compose host goes quiet while old calls finish**

Midway through a change, a single Docker Compose host running a Claude Enterprise MCP tunnel may still be finishing earlier calls while accepting nothing new. That is the stopping tunnel client at work: calls in progress get up to 60 seconds, and fresh requests aren't accepted. Service resumes only after those calls end and the new tunnel client connects. The exception is a change applied with the no-gap procedure, which keeps the host serving.